Claude connectors, which link Claude to tools such as Google Drive, give Claude only the access that the user already has. Each person signs in to the connected tool with their own account, and making a connector available doesn't hand Claude anyone's login. An organization can set up two exceptions on purpose. A custom connector, built by an IT team or vendor, that uses one shared login reaches whatever that login can access. With enterprise-managed authorization, IT authorizes a connector once for everyone.